Rushing between depositions, an associate at a defense firm sets up Anthropic's litigation-legal plugin from claude-for-legal. He talks through his case in general terms, never says which single fact decides it, and forgets to share a sample of the firm's writing.

The `/cold-start-interview` skill has a check for this. When the role is `firm-associate`, it tells Claude to double-check, before writing the practice profile, that two items were captured: the pivot fact, which is the fact the case turns on, and the seed brief, a prior brief in house style that teaches Claude the firm's citation format, structure and tone. The skill calls these two "load-bearing." If either is missing, Claude names it explicitly before writing, so this associate would be told that both the pivot fact and the seed brief are absent.